The equity-research plugin of Anthropic's Claude for Financial Services includes these five skills for ongoing coverage work:

- morning-note (`/morning-note`): morning meeting notes and trade ideas.
- sector-overview (`/sector`): industry landscape and thematic reports.
- thesis-tracker (`/thesis`): maintains and updates investment theses.
- catalyst-calendar (`/catalysts`): tracks upcoming catalysts across coverage.
- idea-generation (`/screen`): stock screening and idea sourcing.

Anthropic states that nothing in the repository is investment advice and that its agents do not make investment recommendations.